To check whether an app's model can be used when the customer's Claude organization pays for usage, compare its ID with this set: `claude-fable-5-2`, `claude-mythos-5-2`, `claude-fable-5-1`, `claude-mythos-5-1`, `claude-fable-5`, `claude-mythos-5`, `claude-mythos-preview`, `claude-opus-5-6`, `claude-opus-5-5`, `claude-opus-5`, `claude-sonnet-5-6`, `claude-sonnet-5-5`, `claude-sonnet-5`, `claude-haiku-5-5`, `claude-haiku-4-5-20251001`, `claude-opus-4-8`, `claude-opus-4-7`, `claude-opus-4-6`, `claude-sonnet-4-6` and `claude-opus-4-5-20251101`. Those are the supported models for Linked billing, a feature that is in beta on the Claude API.